**We have Macs, Linux servers and two people on WSL. Do we need three separate installers for Anthropic's `ant` CLI, and yet another procedure for updates?**

A single install script covers all three environments. It sets up `ant`, the Claude API command-line tool, on macOS, on Linux and on Windows Subsystem for Linux (WSL):

```bash
curl -fsSL https://platform.claude.com/install/ant.sh | sh
```

Updating an installation made this way uses the identical command: run it again. Afterward, `ant --version` checks the installation. Your two WSL users should keep one thing in mind. If they sign in with the CLI inside WSL, they should run their code inside WSL as well so that it finds their sign-in.